Preparing a Rust project to call Claude in Microsoft Foundry takes two `cargo add` commands. The first installs Anthropic's crate with the `foundry` feature turned on, and the second installs `tokio`:

```bash
cargo add anthropic --features foundry
cargo add tokio --features macros,rt-multi-thread
```

A project that authenticates with Microsoft Entra ID runs one further command, which adds the Azure Identity library along with `azure_core` and `anyhow`:

```bash
cargo add anyhow azure_core azure_identity
```